`RETRY: <correction>` and `TAIL: <reason>` are the ledger.py verdicts that handle a failed plan step in `/math-proof:siege`, part of the math-proof plugin for Claude Code. On `RETRY`, the plan judge is launched again as the next attempt, with the correction text placed as the first paragraph of its brief. `TAIL` means planning failed three times, so the run leaves the round loop for the proof tail, where the proof is drafted. The exception is a run directory with no summary.md and no .answer.md or .partial.md file: with nothing to draft from, the skill stops and reports.